**Decision guide: memory, tool-result clearing or compaction for a Claude API agent**

All three of these context engineering strategies have first-party support in the Claude API. To choose among them, first decide whether the problem lies between sessions or inside one session.

**A new session forgets what an earlier one learned.** Choose the memory tool, type `memory_20250818`. It lets the agent take structured notes in persistent external storage, a `/memories` directory, so progress survives across tasks and sessions and need not stay in active context. Whatever the agent chose to save comes back with lossless fidelity.

**The context window fills up during a single session.** Choose tool-result clearing or compaction. Clearing drops old, re-fetchable tool results and keeps the record that the call happened. Compaction distills the contents of the context window into a summary so that a long conversation can continue.

| Need | Tool |
|---|---|
| Carry knowledge from one session to the next | Memory |
| Control context growth within one session | Clearing or compaction |

**Limits to weigh before picking memory.** The memory tool gives no help with in-session growth, and every read or write adds tool-call overhead. The Claude Cookbook context engineering tutorial (March 20, 2026) measured the first limit directly. Its first research session had the memory tool enabled, read four review documents of about 27,000 tokens each, and saved its comparative findings to `/memories`. Context in that session still peaked at 171,935 tokens. Writing the notes file removed nothing from the current window, and the benefit showed up only in the follow-up session that read the notes.